**Q: I'm new to the Anthropic Terraform provider and noticed a resource for "telemetry destinations." What does one actually represent, and does each workspace get its own?**

A: The `anthropic_telemetry_destination` resource describes an OpenTelemetry destination. It brings together four things: an OTLP/HTTP endpoint, the request headers sent with every delivery to that endpoint, what the exported spans contain, and which workspaces the destination covers.

A destination belongs to an organization, not to an individual workspace. The connection to workspaces comes from coverage: a workspace's spans go to every enabled destination that covers it. If two enabled destinations both cover the same workspace, each of them receives that workspace's spans.